For its trivia night question writer, a pub quiz company runs hand-written request code inside a `limited` cloud sandbox on Claude Managed Agents (beta, header `managed-agents-2026-04-01`). One Messages API request carries a fallback credit and stops with a 400 saying the credit `cannot be redeemed from a sandbox with restricted network access; retry without it`. The round of questions is left unfinished.

There are two ways forward. The developer can move the call out of the sandbox, or catch the 400 and send the request again without the credit. Code that runs through Claude Code or the Claude Agent SDK needs no such handler, because both make the retry without the credit themselves. In best-effort mode, the API does not return this 400 at all.